**Case study: how Meridian chose among three Claude models**

Meridian is a fictional engineering consultancy in a Claude Academy demo recorded in August 2026. One prompt extracted three fields from each of 50 project reports, and a task counted as completed only when all three were right. Meridian had set an accuracy floor of 90%, the share of cases a model had to get right before it would ship.

Two cost figures were calculated for each model. The run cost adds up every call in the run. Dividing it by the number of completed tasks gives the cost per completed task, which is the basis for comparing models.

| Model | Completed | Run cost | Cost per completed task |
|---|---|---|---|
| Claude Haiku 4.5 | 42 of 50 | $0.0380 | $0.0009 |
| Claude Sonnet 5 | 50 of 50 | $0.0984 | $0.0020 |
| Claude Opus 5 | 50 of 50 | $0.2323 | $0.0046 |

These figures used the rates listed in August 2026, and results will differ on newer models.

Claude Haiku 4.5 showed the smallest number in the last column, yet it was never in the running, because 42 of 50 is 84% and falls short of the floor. That left two candidates with perfect scores. Claude Sonnet 5 delivered each completed task for $0.0020 and Claude Opus 5 for $0.0046, so Meridian went with Claude Sonnet 5.

The outcome reflects this task and this prompt. On harder work, the most capable Claude model might be the only one to reach the floor, and it is then the correct pick.